The documentation team at a hardware startup wants Claude to answer questions from the company wiki. Their manager, Yuki, agrees on one condition: for now Claude must not edit or remove pages. Her fallback is a note asking everyone never to request edits, which she knows someone will forget.

Claude Enterprise has a setting for this. The wiki is reached through a connector, Claude's link to another application, and where a connector offers a choice of access depth, its write and delete tools are each set to one of three values: Always allow, Needs approval, or Blocked. Setting the write and delete tools to Blocked holds the connector read-only, so Claude can fetch and search pages but not change them. Access depth is controlled by an Owner or Primary Owner, so Yuki should ask one of them to block those tools.